**How to turn on dynamic workflows for a Claude Managed Agents agent (Python)**

Dynamic workflows are part of the Claude Managed Agents beta. With them enabled, an agent can write a workflow and start a run, in which other agents handle the pieces of a large job in their own threads.

1. Check the SDK version. The Python SDK needs 1.13.0 or later. That release line types the `multiagent_20261001` block as `BetaManagedAgentsMultiagent20261001Params` and has a type for each `workflow_run.*` event. The TypeScript SDK uses the same name for the block's type.

2. Create the agent with workflows enabled and a system prompt that says when a run is called for. The SDK adds the `managed-agents-2026-04-01` beta header to this call by itself.

```python
agent = client.beta.agents.create(
    name="Contract Reviewer",
    model="claude-opus-5-6",
    system="You review contracts. When you're asked to review more than a few contracts, start a workflow run that reads them in parallel and combines the findings. Review one or two contracts yourself, without a run.",
    tools=[{"type": "agent_toolset_20260401",
            "default_config": {"permission_policy": {"type": "auto"}},
            "configs": [{"name": n, "enabled": False} for n in ("web_fetch", "web_search")]}],
    multiagent={"type": "multiagent_20261001", "workflows": {"type": "enabled"}},
)
```

The `multiagent` setting only makes runs possible. The prompt line about when to start one should always accompany it.

3. If you define the agent in an `ant apply` agent file instead, write the same block in the file's YAML frontmatter:

```yaml
multiagent:
  type: multiagent_20261001
  workflows:
    type: enabled
```

4. Create a session and describe the job in a `user.message`. Your client has no endpoint to call that launches a run. The agent reads the request, chooses whether a run is warranted, and writes the workflow itself. Someone who wants a run for a particular job can say so in the `user.message`.